**`confirmed_good_standing` in the entity-compliance health audit**

`confirmed_good_standing` is the date on which an entity's good standing was last confirmed, as held in the tracker of the entity-compliance skill in Anthropic's claude-for-legal corporate-legal plugin. The skill's health audit reads it in two ways. With no date at all, it is unknown whether the entity is in good standing, which the audit flags as a risk if a transaction requires a certificate on short notice. With a date older than 12 months, the confirmation counts as stale and worth refreshing, especially when M&A or financing is anticipated.